**For long coding sessions in Claude I've been jumping from High straight to Max because I thought nothing sat between them. Is that right?**

There is a level in between, called Extra high (xhigh). Like the other effort levels, it determines how much thinking Claude applies to a response. Extra high is designed for long-running coding and agentic tasks, which matches your use. It offers deeper reasoning than High without the full token cost of Max. The condition is the model: Extra high is available on Claude Opus 4.7 and newer models. To select it in the Claude app, click the model name next to the send button, click "Effort," and choose Extra high.